Whether a Claude API request with tools costs more than its tokens depends on the kind of tool. With client-side tools, the bill is calculated as for any other request: input tokens, counting whatever is in the `tools` parameter, plus generated output tokens. With server-side tools, a charge based on usage can come on top, such as the per-search fee for web search. Input tokens, output tokens and server-side usage charges together make up tool use pricing.